**Allowlisting remote MCP servers by URL**

For an organization that wants terminal Claude Code to talk only to approved remote MCP (Model Context Protocol) servers, the Enterprise Admin Console offers a URL allowlist. Remote servers must match an entry to be connected, and whatever developers or projects configure in their own settings is disregarded. Built-in servers and the servers managed on the computer fall outside the restriction. The allowlist is the **Allowed plugin MCP servers** field, found on the **Connectors** page of **Desktop 3P**.